# Proposal memo: give the ticket-labeling agent its own identity

**Recommendation:** connect the labeling agent to the helpdesk's OAuth-protected MCP server with workload authorization grants (WAG), a feature of Claude Managed Agents.

**Why it fits.** The labeling agent handles every new ticket and represents no individual person, which is the situation WAG is meant for. Its calls would reach the server under the agent's identity rather than under the developer's. We would have no token or secret to generate, keep, or rotate. The mechanism builds on the Workload Authorization Grant draft specification (draft-carleton-workload-authz-grant on the IETF datatracker).

**What stays as it is.** The assistant that reads one employee's email acts for that specific user. It should authenticate with that user's token, stored in a vault, and it is outside this proposal.

**Availability.** WAG is in beta on the Claude API and is offered by request. We need to apply for our organization at claude.com/form/workload-authorization-grants, and requests use the header `anthropic-beta: managed-agents-2026-04-01`.

**Data retention.** The feature isn't eligible for zero data retention (ZDR). The one exception is self-hosted Managed Agents under Legacy ZDR. Sessions are stateful resources, and a transcript persists until we delete it.

**Model choice.** The agent runs on `claude-sonnet-5-5`, which is supported. The full set of supported models, should we switch later:

- `claude-opus-5-6`, `claude-opus-5-5`, `claude-opus-5`, `claude-opus-4-8`, `claude-opus-4-7`, `claude-opus-4-6`, `claude-opus-4-5-20251101`
- `claude-sonnet-5-6`, `claude-sonnet-5-5`, `claude-sonnet-5`, `claude-sonnet-4-6`
- `claude-haiku-5-5`, `claude-haiku-4-5-20251001`
- `claude-fable-5-2`, `claude-fable-5-1`, `claude-fable-5`
- `claude-mythos-5-2`, `claude-mythos-5-1`, `claude-mythos-5`, `claude-mythos-preview`